**We're taking our Claude Managed Agents client to Amazon Bedrock. It branches on `evaluated_permission`, and we left every custom tool on default permissions. Will that branch still work?**

Not with that agent definition. On Amazon Bedrock, and also on a self-hosted Claude Managed Agents server, an agent's `agent.custom_tool_use` events have no `evaluated_permission` when none of its custom tools sets `permission_policy`. Your client would have no value to branch on.

Setting the field on at least one custom tool of the agent avoids this. You don't have to set it on all of them:

```json
{
  "type": "custom",
  "name": "get_weather",
  "description": "Fetch current weather for a city.",
  "input_schema": {
    "type": "object",
    "properties": {
      "city": { "type": "string", "description": "City name" }
    },
    "required": ["city"]
  },
  "permission_policy": { "type": "auto" }
}
```